**Q: Which Claude Compliance API activity types cover an OAuth app from creation to revocation?**

Three types in the activity feed (`GET /v1/compliance/activities`) track the OAuth app lifecycle:

| Activity type | What it records |
|---|---|
| `platform_oauth_app_created` | An OAuth app was created |
| `platform_oauth_app_updated` | An OAuth app was updated |
| `platform_oauth_app_revoked` | An OAuth app was revoked |

All three carry a required `oauth_app_id` field containing the app's tagged ID. Because the field is present on each type, you can group the returned activities by `oauth_app_id` to follow a single app through its creation, its updates and its revocation.